An ICANN registration, a WHOIS lookup result, a payment receipt for the domain registration, an SSL certificate and the use of a domain-specific email address can each serve as evidence to Anthropic that someone owns a URL. That evidence matters when a page already shows up in Claude outputs and its owner wants access to it blocked. The owner emails Anthropic a request to block the URL and includes the ownership proof, a route that is open for any content type.